A network engineer at a retail chain sends all outbound traffic through a corporate proxy with its own certificates. Before the company restricts which services can be used to reach Claude, he asks whether the proxy address has to be approved somewhere, and whether the restriction will keep developers on the company's cloud account.

Both answers are no. Claude Code's managed `allowedProviders` setting (v2.1.285 or later) lists permitted providers such as `"anthropic"` or `"bedrock"`, and it checks endpoint variables against pinned values when traffic goes somewhere other than a provider's own service. The list doesn't judge the network path, such as `HTTPS_PROXY` and certificate settings, so the proxy needs no pin. Nor does it judge a cloud provider's credential and tenancy variables, so listing `"bedrock"` allows the service without checking which credentials a session brings.